**Preventing Duplicate Connections in Zoom RTMS**

Zoom RTMS streams media such as audio, video and transcripts from a meeting, webinar or Video SDK session to a backend. Each stream is announced by a webhook event (`meeting.rtms_started`, `webinar.rtms_started` or `session.rtms_started`) and identified by an `rtms_stream_id`. The RTMS lifecycle flow document in the Zoom plugin, a partner-built plugin in the anthropics/knowledge-work-plugins repository, labels one duty **CRITICAL**: the backend has to track active sessions so that it never opens duplicate connections to the same stream.

The pattern it gives uses a JavaScript Map named `activeSessions`, keyed by the stream ID:

```javascript
const activeSessions = new Map();

function handleRTMSStarted(payload) {
  const streamId = payload.rtms_stream_id;
  
  if (activeSessions.has(streamId)) {
    console.log('Already connected to this stream, ignoring');
    return;
  }
  
  activeSessions.set(streamId, {
    startTime: Date.now(),
    idValue: payload.meeting_uuid || payload.session_id
  });
  
  connectToRTMS(payload);
}

function handleRTMSStopped(payload) {
  const streamId = payload.rtms_stream_id;
  activeSessions.delete(streamId);
  // ... cleanup
}
```

Order matters in the start handler. The check comes first, and a stream already in the Map is ignored. A new stream is recorded before `connectToRTMS(payload)` runs. When the stop handler fires, `activeSessions.delete(streamId)` removes the entry.

Each entry holds two values. `startTime` records when the session was marked active, and `idValue` holds the identifier of the meeting, webinar or session. That identifier depends on the Zoom product: meetings and webinars use `meeting_uuid`, while Video SDK sessions use `session_id`. The expression `payload.meeting_uuid || payload.session_id` lets a single handler serve all three products.